From Claude Code v2.1.261 on, getting Bash-style word editing in the prompt takes no configuration: those keys use readline conventions in every case. An older settings file may still hold a value of `"classic"` or `"readline"` for this purpose. That line can stay without invalidating the file, since Claude Code continues to accept it, but neither value does anything now. The key is `keybindingFlavor`, deprecated as of v2.1.261, unset by default, and permitted in user, project, local, and managed settings.